Elena configured company laptops to attach a custom authorization header to telemetry. Now the audit log shows `auth.denied` with `reason: invalid_token` on `/v1/logs` and `/v1/metrics`.

Those entries come from Claude apps gateway, and the cause is `otelHeadersHelper` in a machine's managed settings. In a Claude Desktop session on that machine, Claude Code sends the `Authorization` header from the helper to the gateway's telemetry relay in place of the session token, and the request is denied. Elena should remove the helper from those settings.

Older versions have a second trigger. When the Claude Code version bundled in Claude Desktop is earlier than v2.1.307, an `Authorization` header in `OTEL_EXPORTER_OTLP_HEADERS`, or in a per-signal form of that variable, in those managed settings causes the same denial. On such machines she removes the variable.